While porting an image-processing tool, Kwame sees that the faithful translation of one routine copies a buffer it could have reused. He knows a faster way and is tempted to hold the file until it is tuned.

The Claude Code Migration Kit's `templates/RULEBOOK.md` says the first pass optimizes for correct translation, not performance. A translation known to be slow but faithful is acceptable, provided it is marked `PERF(port):` with one line on what the fast version would be. Then the work moves on. Kwame's note could look like this:

```
// PERF(port): reuse the buffer instead of copying it
```

`PERF(port):` is one of the template's greppable markers for deferred decisions, which form the queue for later steps, so his idea is recorded in the fixed format and the file ships in its faithful form.